**unstable_v2_prompt() is gone from my TypeScript Agent SDK version. How do I ask Claude a single question and print only the final answer?**

Call `query()`, the V1 interface, with your prompt and put the model inside `options`. You iterate what it returns with `for await`. The answer arrives in the message whose `type` is `"result"` and whose `subtype` is `"success"`:

```typescript
import { query } from "@anthropic-ai/claude-agent-sdk";

const q = query({
  prompt: "What is 2 + 2?",
  options: { model: "claude-opus-4-7" }
});

for await (const msg of q) {
  if (msg.type === "result" && msg.subtype === "success") {
    console.log(msg.result);
  }
}
```

This is the equivalent of the one-shot `unstable_v2_prompt()` call, which TypeScript Agent SDK 0.3.142 removed along with the rest of the V2 session API.